A service trades its JWT at `POST /v1/oauth/token`, receives an access token, and then gets `403` on a Claude API call. In Workload Identity Federation, Anthropic's mechanism for swapping identity provider JWTs for short-lived tokens, that sequence shows that the exchange itself worked. What is missing is permission: the minted token's scope does not grant access to the endpoint being called. The setting to review is `oauth_scope` on the federation rule, checked against the OAuth scopes required by that endpoint.